**Can you give me concrete examples of tedious, recurring work that startups have handed to agents? I keep seeing vague claims.**

Anthropic's "The Claude Code guide for startups" (August 20, 2026) names three specific cases in its discussion of accelerating processes with agents. Crosby summarizes thousands of legal documents with subagents. Commure sweeps claims data to flag anomalies across sites. Translucent continuously mines hospital financial data for warning signs that, in the guide's words, "no analyst team could catch in time." The guide says this kind of work was often routine, and that agents took it on so more attention could go to competitive advantage, customer relationships and top-line growth.